**Q: Does the Sentry webinar on claude.com actually show MCP being used in demos, and does it get into concrete coding tasks?**

Yes on both counts. "Building with MCP and Claude Code: Sentry's 0 to 1 Story" includes live demonstrations of how Sentry uses Model Context Protocol (MCP) with Claude in the solutions the company has built. For coding work, the session covers practical use cases for Claude Code in professional development environments, and its listing describes the range as running from code review automation to complex refactoring tasks. The webinar is available on demand.